To save database space, a chemistry tutoring app deletes a long unreadable string from each stored reply, assuming it is noise. That string is the stronger model's guidance.

The app uses the advisor tool on Claude's Messages API (beta header `advisor-tool-2026-03-01`), where an executor model consults an advisor model. With `claude-opus-5-6` advising, the `advisor_tool_result` block holds the encrypted variant:

```json
{
  "type": "advisor_redacted_result",
  "encrypted_content": "EqQBCkYIBRgCIiQ5ZjE0N2M2OC0yYWIxLTRkZTktYjA3ZC1hZTUyMzkxYjhkMmU..."
}
```

In a multi-turn conversation, the app should send the complete assistant content back in later requests, with result blocks exactly as received. On the next request the server decrypts the block and renders the advice into the executor's prompt, so the app never has to read it. The procedure stays the same for every advisor model, including those such as Claude Opus 4.8 that return plaintext `advisor_result` content: store the blocks whole and return them unmodified.